**The background re-check in Claude Desktop**

The background re-check is how a running Claude Desktop notices that its bootstrap server, the organization's endpoint for per-user configuration, now returns different settings. A change takes effect when a re-check returns changed values and a second check about 30 seconds later returns the same values. The setting then determines what follows. A few settings apply without a restart, some start to apply at once while the app still asks for a restart, and every other setting applies only after a restart.